Merging Claude's web-sourced answer with your own copy, or running it through further processing, counts as modifying the output of the Claude API's web search tool. In that case, consult your legal team and display citations as appropriate based on that consultation. Passing the output to end users as it came from the API leaves no such discretion, since the original source must be cited. The references to work from are the `web_search_result_location` objects found in the `citations` array on Claude's `text` blocks.